**If a government agency asks Anthropic for my data, does Anthropic just hand it over?**

No. Anthropic's policy is that it does not disclose information about customers or end users of its services in response to a government request unless the request follows valid legal process. A request that lacks such process is not enough under ordinary circumstances.

The policy has one exception. Anthropic will disclose information without that process if it believes there is an emergency that may result in imminent physical harm or death, and if providing the information without delay may avert that emergency. Outside that situation, valid legal process is the requirement, whether the information concerns a customer or an end user.